Jane Street is a global trading firm. It builds the models, strategies and systems that price and trade a wide range of financial instruments. Anthropic profiled the firm in a customer case study titled "Frontier intelligence a trading firm can trust," which says that Jane Street's edge depends on the quality and speed of its quantitative research. The case study describes how the firm put Claude models to work in research, engineering and design.